**Q: Object selected in Claude Docs. Which key gets me to its controls?**

Press Return on a Mac, or Enter on Windows; Return is simply the Mac name for the key that Windows keyboards label Enter. With an object selected, that key moves you into the selected object's controls. The shortcut is specified for a doc you can edit, so check that you have edit access to the doc you're in. A selected placeholder, meaning a section Claude hasn't written yet, has its own behavior in Claude Docs: there, Return (Enter) adds a new line below the placeholder.